**Q: I'm worried we'll pin the Claude Enterprise MCP tunnel to one version and wake up one day unsupported with no warning. Can that happen? And does support even cover the container images, or just the Helm chart?**

Anthropic gives notice before it raises the minimum supported version, so the floor does not move unannounced. That minimum is Helm chart 3.0.0: Anthropic supports chart 3.0.0 and later for MCP tunnels in Claude Enterprise.

Support extends to the images of those releases too. For release 3.0.0 (December 15, 2026), those were the proxy image `tunnel-gateway` `v1.0.0` and the tunnel client image `tunnel-client` `v0.4.9`. To see where you stand, run `helm list -n mcp-tunnel` on an install made with `helm`, or check the image digests in the deployment directory's `.env` file on Docker Compose.